**Claude apps gateway login in Claude Code**

A Claude apps gateway is a self-hosted login option for Claude Code, available if the user's organization runs one. The organization's admin pre-configures the gateway URL. When the user types `/login` in Claude Code, it opens directly on the **Cloud gateway** screen, and the user signs in there with corporate SSO (single sign-on).